A Claude Tag Bundle is an object that gives Claude tools in Slack, specifically in the channels and workspaces the Bundle is attached to. It can also load plugins into Claude's sessions, and those plugins bring components such as skills, hooks, and MCP servers. Claude Enterprise organizations can manage a Bundle's plugins from their own systems through the Claude Tag API, which is in beta, so that each team's workflows are available to Claude in Slack.